Out of caution, an irrigation-advice app asks a farm to reconnect its Claude account after any error during credential renewal. Growers are tired of the prompts.

Many of those prompts are needless. The app bills farms through Linked billing in Claude Platform OAuth, a Beta Service, and the right response to a failed refresh depends on whether the refresh token reached `auth.claude.com` and was used. The same token can be sent again in these cases:

| Result | Meaning | Action |
| --- | --- | --- |
| Server not reached, including a connect timeout | Token wasn't sent | Send later |
| `429` | Nothing revoked | Wait, then send |
| `503` refusal | Nothing revoked | Wait, then send |
| Other `4xx` except `invalid_grant` | Nothing revoked | Fix the cause, then send |

A `503` is a refusal only with a `retry-after` header and a top-level `"type": "error"` in the body. Read timeouts, other `5xx` responses and `invalid_grant` follow stricter rules.